Where does an admin look for evidence that the GitHub repositories available to Claude through a Bundle were altered? Removing a team's repository from a Claude Tag Bundle, or adding a new one, is a repository change, and a repository change records an event. That event goes to the Claude Tag Activity Feed. Admins who make these edits from their own systems use the Claude Tag API, a beta that is available only to Claude Enterprise organizations.